Suppose your product calls the Claude API for end customers, and not one of them needs an Anthropic program (the Cyber Verification Program, for example) through your platform. You then have no enrollment step to build. The same goes for an organization where enrollment link creation isn't enabled. In either situation you can leave out the Verification Portal enrollment link, the URL that sends an end customer to connect their user profile with their Anthropic organization.